Web Expert is one of two skills in the Nimble plugin for Claude, and it handles one-off fetches, real-time lookups and live research. The plugin's listing in the Claude marketplace gives it four abilities. It can extract content from any URL, run web searches, discover URLs with site mapping, and bulk-crawl entire sections of a website.